A founder has an investor presentation due and a large feature half built, with only one colleague to share the load. She wants to know how other tiny teams get both kinds of work done.

The two founders of Juno, an AI health assistant for people with chronic illness, lean on Claude Code and Claude Cowork to move fast. Claude Code is Anthropic's agentic coding tool, and Cowork brings agentic capabilities to non-technical knowledge work. For Juno's team, Cowork can take a task like building a pitch deck most of the way to done on its own. For heavier work, the team kicks off large batches of agents, sometimes around 100 at once, to work a complex build in parallel. CEO Marshall Gould gave the reason: "Being a team of two, you have to be extremely efficient."